If a Claude Code hook with the matcher `Edit.*` fires unexpectedly on `NotebookEdit`, the cause is that regular-expression matchers are unanchored and succeed on a hit at any position. Wrapping the pattern in `^` and `$` (`^Edit$`) restricts it to the full name. A prefix can be targeted with `^Notebook`, and all tools of the `memory` MCP server with the matcher below. The check behind this is JavaScript's `RegExp.prototype.test`.

```json
{
  "hooks": {
    "PreToolUse": [
      {
        "matcher": "mcp__memory__.*",
        "hooks": [
          { "type": "command", "command": "/path/to/check.sh" }
        ]
      }
    ]
  }
}
```